**Login failures in the Zoom Windows Meeting SDK**

Login errors in the Zoom Windows Meeting SDK carry names that begin with `LoginFail_`. The Zoom plugin's troubleshooting guide for v6.7.2.26830, kept in the `anthropics/knowledge-work-plugins` repository, lists codes 0 through 13 and code 100.

Code 0, `LoginFail_None`, is the initial status. The next four describe the login method or the user's account: `LoginFail_EmailLoginDisable` (1) means email login is disabled, `LoginFail_UserNotExist` (2) a user who does not exist, `LoginFail_WrongPassword` (3) an incorrect password, and `LoginFail_AccountLocked` (4) a locked account. `LoginFail_SDKNeedUpdate` (5) says the SDK version is unsupported, and `LoginFail_TooManyFailedAttempts` (6) reports too many failed attempts.

Verification problems follow. `LoginFail_SMSCodeError` (7) and `LoginFail_SMSCodeExpired` (8) cover the SMS verification code, `LoginFail_PhoneNumberFormatInValid` (9) an invalid phone number format, and `LoginFail_LoginTokenInvalid` (10) an invalid login token. Code 11, `LoginFail_UserDisagreeLoginDisclaimer`, means the user disagreed with the login disclaimer. Code 12, `LoginFail_Mfa_Required`, means multi-factor authentication (MFA) is required. Code 13 asks for date-of-birth information, and its name is spelled `LoginFail_Need_Bitrthday_ask`. Any other issue is code 100, `LoginFail_OtherIssue`.

A separate table of general network and server errors holds four related credential codes, each with a solution. Error 1002 is a wrong user password, so the password should be checked. Error 1019 means web login was locked after 6 failed attempts, and support must be contacted to reactivate it. Error 3023 is an SDK authentication failure caused by an invalid SDK key or secret, which calls for checking credentials. Error 3024 means the account does not support using the SDK, and the license type should be verified.